**Deciding whether a missing note is really missing**

Before reporting that an attester left no explanation, confirm that the Claude Compliance API Security posture response included comments at all. This Python test is true only when no note was saved:

```python
no_note = (posture["comments_status"] == "available"
           and attestation["comment"] is None)
```

With any other `comments_status`, such as `not_enabled`, the note is `null` regardless. A note that does come through runs to 2,000 characters at most and sits in `comment`, next to `attested_at`, the RFC 3339 UTC time of the attestation.